On a whiteboard at a ski-rental chain, a developer has drawn two arrows: inventory counts going to an agent, and a reorder report coming back. The open item is which calls cover each arrow.

Both directions in Claude Managed Agents run through one Python namespace, `client.beta.files`. Inbound, `upload` sends the file, and the session mounts it through an entry in `resources`. Outbound, the agent writes to `/mnt/session/outputs/`; `list`, scoped with `scope_id=session.id`, finds the session's files, and `download` fetches each one.

```python
# In
with open("data.csv", "rb") as f:
    file = client.beta.files.upload(file=f)
resources = [{"type": "file", "file_id": file.id, "mount_path": "/data.csv"}]

# Out, after the session has run
files = client.beta.files.list(
    scope_id=session.id,
    betas=["managed-agents-2026-04-01"],
)
for f in files.data:
    if f.downloadable:
        content = client.beta.files.download(f.id)
```

`resources` is passed to `client.beta.sessions.create`. The `downloadable` check matters because mounted inputs appear in the list too.